# What a resumed request inherits on a message thread

Message threads (beta) in the Anthropic Python SDK keep a conversation on the server. When `resumption` is enabled together with the `resumption-2026-10-08` beta, a reply can end before it is complete, and the program can ask for the rest.

The way to ask depends on what was running. After a plain turn, `thread.send()` with no messages resumes the reply. After a stop inside `thread.tool_runner()`, calling `thread.tool_runner()` once more does it. A runner made by `client.beta.messages.tool_runner()` has no such route, because its thread is not exposed.

A resume inherits arguments from the call that stopped:

| Item | On resume |
|---|---|
| The stopped call's arguments, credentials included | Carry over unless you pass new ones or replace them with `thread.update()` |
| The stopped call's `fallback_credit_token` | Does not carry over |
| New `extra_headers` | Replace all earlier ones, `Authorization` included |
| Changes to most request fields | Rejected by the API |

The third row matters when adding a single header. Nothing is merged, so an `Authorization` header that was sent through `extra_headers` earlier has to be part of the new set if it is still wanted.

With a tool runner, `thread.update()` remains the right tool for replacing inherited arguments. `set_messages_params()` leaves them in place in two cases: when you edit a value in place, and when you give it the thread's own value.